`"enabled": False` on `web_fetch` and `web_search`, set in the `configs` list of `agent_toolset_20260401` (the built-in toolset of Claude Managed Agents), turns off an agent's web tools. In Python the setting looks like this:

```python
"configs": [
    {"name": "web_fetch", "enabled": False},
    {"name": "web_search", "enabled": False},
],
```

An agent configured this way is unsuited to work that reads live prices, a competitor-pricing report being the example. Such a job needs an agent with both tools at `enabled: true`. If the environment uses `limited` networking, the tools also reach only the hosts listed in `allowed_hosts`.